**Quick responses sometimes give me a `diagnostics` object whose `cache_miss_reason` is null. How should my code treat those?**

As undecided. In Claude API cache diagnostics, `{"cache_miss_reason": null}` means the comparison with your previous request was still running at the moment the response was serialized. That can occur when the response starts very quickly, which matches what you're seeing.

Don't merge this case with `diagnostics` being `null` itself, which can mean that nothing diverged before the last breakpoint. The pending value confirms neither a match nor a change, so check the next turn. Python code can keep the cases apart like this:

```python
diagnostics = response.diagnostics
if diagnostics is None:
    print("No divergence detected.")
elif diagnostics.cache_miss_reason is None:
    print("Comparison still pending.")
else:
    print(f"cache_miss_reason: {diagnostics.cache_miss_reason.type}")
```